`unset` clears three shell variables that would otherwise reach your server when you restart a self-hosted Claude Managed Agents Docker Compose stack after a full disk. Run it in the terminal where you issue Compose commands, ahead of the restart:

```bash
unset ANTHROPIC_BASE_URL ANTHROPIC_API_KEY ANTHROPIC_AUTH_TOKEN
```

Skip it, and Compose forwards whatever values those variables hold. The server then applies them to its own model calls.